# Pairing session: two ways to fail at "just think less"

Two engineers are trimming thinking, the reasoning Claude does ahead of its reply, from a chat service built on the Claude API.

**Ines:** I set `"thinking": {"type": "disabled"}` everywhere. The route that calls Claude Mythos Preview now returns a 400.

**Tomas:** What is in the body?

**Ines:** An `invalid_request_error`. It starts with `"thinking.type.disabled" is not supported for this model.` Then it says thinking defaults to adaptive mode when not specified, and mentions `"thinking.type.enabled"` with `"budget_tokens"` for extended thinking.

**Tomas:** Claude Mythos Preview has no off setting. It always thinks.

**Ines:** So how do I reduce the thinking on that route?

**Tomas:** Remove the `thinking` parameter and pick a lower level in `output_config.effort`.

**Ines:** Done. The second failure is on a different model, one that accepts thinking off. The early turns work, and then a later turn gets a 400 `invalid_request_error` too.

**Tomas:** Does the service adjust effort along the way?

**Ines:** Yes. Conversations begin at `low`, and a per-message effort change moves them to `high` when a question looks hard.

**Tomas:** That is the cause. On a model that enforces this rule, effort can't shift to another level mid-conversation while thinking is off. The message offers two choices: stay at the level already in effect, or enable thinking.

**Ines:** And "enable thinking" means what, exactly?

**Tomas:** Adaptive thinking. Send `{"type": "adaptive"}` or drop `thinking` from the request. Otherwise, delete the change and let the conversation remain at `low`.